**Spend jumped after an update**

Ingrid, a finance partner for an engineering division, tracks Claude Code spending on a weekly chart. After the company rolled out a newer version, the line stepped upward, although headcount and workload were flat. She asked whether developers had changed their habits.

The likelier cause is a change in what gets counted. Her chart reads the OpenTelemetry metric `claude_code.cost.usage`, which increments after API requests. On Claude Code v2.1.326 and later, the counter also includes Claude Code's own auto mode classifier requests when the session uses credentials such as an API key, a cloud account, or an Enterprise `/login` sign-in. In those setups, totals can step up after an upgrade.

To line the step up with the rollout, her administrator can set `OTEL_METRICS_INCLUDE_VERSION=true`, which adds the `app.version` attribute that is off by default.